**Claude Code won't start and mentions another organization's commands**

If Claude Code in the terminal refuses to start and its message explains that it runs commands only from the organization whose commands ran on the computer first, it has stopped using the organization's Enterprise Admin Console connection. With a provider set by the developer or by the computer, it would start, but without that connection. Two conditions combine to produce this at the next start: the computer doesn't accept the organization's commands, and the JSON on the console's **Claude Code** page sets `hooks`.